A workplace technology manager prepares a quarterly review of how much the company uses Zoom chat. She wants reports on messages and sessions, and afterward would like the same script to post a short note to a leadership channel.

These are two different permissions in Zoom's classic OAuth scopes, as recorded in the Zoom plugin's oauth reference in anthropics/knowledge-work-plugins. The reporting comes from `imchat:read:admin`, described as "View all users history and channels", whose APIs are Get chat message reports and Get chat sessions reports. Posting comes from `imchat:write`, which is for sending a team chat message to a Zoom Team Chat user or channel and has one API, Send IM messages. Neither scope lists the other's APIs, so her script requests `imchat:read:admin` for the numbers and `imchat:write` for the note.